**Finding a leftover key in the Claude Console**

A two-person team behind a recipe-planning app moved their workspace provisioning script to a fresh secret last week, and its calls succeed. One of them now wants the retired secret gone, but scrolls through the Claude Console's **API keys** page without spotting it.

That page lists Developer API keys, the ones used to call Claude through APIs such as Messages. The provisioning script uses a Console Admin API key, a stored secret that belongs to the Claude Console organization and manages the whole of it. This kind of key is deleted on the **Admin keys** page in the Claude Console:

https://platform.claude.com/keys/admin-keys

Deleting it there is the final step of a replacement, following the creation of the new key and the check that the script works with it.